**Q: Am I right that the Zoom plugin's Form Completion Assistant recommends hiding SSNs and card numbers entirely, not partly?**

Yes. Full masking is the recommended privacy pattern in that use case, which comes from the partner-built Zoom plugin in Anthropic's knowledge-work-plugins repository. It hides sensitive fields completely from the support agent in a Zoom Cobrowse SDK session, and it is meant for SSNs, passwords, credit cards and medical records. The configuration looks like this:

```javascript
const settings = {
  piiMask: {
    maskType: "custom_input",
    maskCssSelectors: ".pii-mask, .sensitive, [data-private]"
  }
};
```

With `maskType` set to `"custom_input"`, the selector string covers fields with the class `pii-mask`, fields with the class `sensitive`, and fields that carry a `data-private` attribute.